A merchant risk reviewer spent most of each review gathering information from several systems that did not talk to each other, and a single case could take hours. Her team lead asked whether AI had shortened that kind of work anywhere.

The PayPal case study on claude.com reported that it had at PayPal. Claude enhanced three kinds of work there: merchant underwriting, compliance review, and deal cycles. It did so in two ways, by increasing review efficiency and by consolidating data that had previously been spread across multiple siloed tools. According to the study, reviews that once took hours took a fraction of the time, so the team lead quoted that result in its general form.